The database administrator at a grain cooperative wants to tell apart the kinds of traffic from a crop-pricing agent's backend: routine queries, background housekeeping, and schema changes. The developer assumed a single address had to serve everything.

A self-hosted Claude Managed Agents server on `store.backend: postgres` can split them. `store.database_url` (`CMA_STORE__DATABASE_URL`) is the required main connection string. Three optional ones fall back to its value when unset:

* `store.control_database_url` carries the server's own upkeep connections, such as its heartbeat.
* `store.listen_database_url` carries the single connection on which the server listens for notifications.
* `store.migrate_database_url` is what the server's `migrate` command uses.

The developer sets only those that should differ from the main string. One restriction affects the choice: a connection pooler in transaction mode can't carry the listener connection or the `migrate` connection.